**Q: Last time I looked, Opus was $15 in and $75 out. Which Claude models is that, and is it still "the Opus price"?**

Those figures belong to Claude Opus 4.1 and Claude Opus 4. Both are listed, per million tokens (MTok), at $15 for base input, $18.75 for 5-minute prompt cache writes, $30 for 1-hour prompt cache writes, $1.50 for cache hits and $75 for output.

Both models are retired, with exceptions: Opus 4.1 remains on Claude Models on Google Cloud (Google managed) and Bedrock, and Opus 4 remains on Claude Models on Google Cloud (Google managed). Later Opus models cost less. Claude Opus 4.5 is $5 input and $25 output per MTok, and Claude Opus 5.6 is $4 and $20.